A five-minute cache is cheaper to write than a one-hour cache, but a run with a longer pause can end up more expensive. That trade-off reached third-party (3P) Claude Desktop installs without the Admin Console on 2026-12-15, when v19.28495.1 shortened the conversation cache requested from the model provider from one hour to five minutes. The feature affected was scheduled tasks.